**Deleting a telemetry destination, Claude API. What do I pass to say which one?**

Pass its ID in the URL path. The Delete a Telemetry Destination endpoint takes one path parameter, `destination_id`, a string holding the ID of the destination. Telemetry destination IDs have the form `tdst_...`. The value fills the last segment of the path:

```
DELETE /v1/organizations/telemetry_destinations/{destination_id}
```

In a shell, you can keep the ID in a variable and build the URL as `https://api.anthropic.com/v1/organizations/telemetry_destinations/$DESTINATION_ID`. That ID determines which destination is removed together with its workspace list, and a deleted destination can't be restored, so make sure it's the right `tdst_` value.